Priya's manager at a logistics firm asks her to add one meeting capability to their internal Windows tool. She has the SDK unpacked on disk but no example for that exact capability, and she wonders where in the header files to look.

The zoom-meeting-sdk-windows skill, from the partner-built Zoom plugin in Anthropic's knowledge-work-plugins GitHub repository, gives a fixed route for the Zoom Windows Meeting SDK. After reading the SDK Architecture Pattern document, she finds the feature's controller in this file:

```
SDK/x64/h/meeting_service_interface.h
```

Then she finds the feature's own header in this directory:

```
SDK/x64/h/meeting_service_components/
```

Finally she follows the universal pattern, which the skill writes as Get controller → Implement listener → Use methods. The route works, the skill says, because every feature of the SDK is built the same way, so the headers hold what she needs.